**Primary Owner and Owner roles in custom data retention**

Primary Owner and Owner are the two roles that can set custom data retention periods for an organization on a Claude Enterprise plan. A retention period determines how long Claude stores the organization's chat and project data. Holding either role is sufficient, and a user must have one of them to set a period. Saving a changed period immediately and permanently deletes any data that falls outside it.